**I kicked off a big task in Claude at my desk and now I'm on the train. Any way to see how it's going?**

Open Claude Mobile. In the new Claude experience, which merges chat and Claude Cowork, a task started at your desk appears on your phone too. From there you can follow its progress, reply when Claude asks you a question, and redirect the work. You can also begin a task on the phone, and Claude continues working on it in the cloud. A task that uses files or apps on your computer still needs Claude Desktop to be open on that computer.